A cost accountant reviewing a quote distrusts the labor hours: past job records match the planned times suspiciously well, and he suspects they were booked automatically. The quoting chain in Anthropic's Claude for Manufacturing plugin gives him an internal sheet on which every operation names where its hours came from. There are four possible bases: a current routing, closed-job actuals, the design, or first principles. Each operation also shows the spread and how far two sources disagree. Actuals that look like backflushed standards are flagged, and they never outrank the hours derived from the design. This detail is for the plant's own review. Hours, ranges and basis labels never reach the quote that the customer sees, so he can check the basis for each operation on the internal sheet while the customer's document stays free of it.